**Q: I came across something called Rapid7 Platform MCP while browsing Claude's marketplace. What does it actually do?**

Rapid7 Platform MCP is a plugin listed in the Claude marketplace on claude.com, where its listing calls it "The MCP for the Rapid7 platform". According to that listing, its purpose is to let your AI product connect to your Rapid7 data, and the connection goes through what the listing describes as the secure MCP gateway. The listing page carries an "Add to Claude" link and names the tools that the plugin exposes, which include tools for listing investigations and for querying logs.